An engineering manager with admin rights on his team's issue tracker is asked to register a teammate's new bot, and he wants to know what goes in each field of the form. The bot is the Linear × Claude Managed Agents bridge from anthropics/claude-quickstarts, a server that passes Linear @mentions to a Claude agent, and Linear needs an OAuth app for it.

He opens Administration → API → OAuth Applications → Create new. With `<url>` standing for the bridge's public address, he fills in:

- Developer URL: any real `https://` URL, since it is only cosmetic.
- Callback: `<url>/oauth/callback`.
- Webhook: `<url>/linear-webhook`, with events set to Agent session events.

The webhook is how Linear tells the bridge about an @mention or an assignment. Last, the app's client ID, client secret and webhook secret are copied into the bridge's `.env` file.